**We archived a bunch of old vaults and credentials on an earlier release of self-hosted Claude Managed Agents. Archiving wiped the secrets, right? We're about to move to 0.20.0.**

Don't count on it. For vaults or credentials that were archived before 0.20.0, the secrets can remain in your database or in your secret manager. The fix is to delete those archived items.

Timing is flexible here: the deletion can happen ahead of the upgrade or once it's finished. Make a list of every vault and credential you archived while running a release earlier than 0.20.0, and delete each of them so that their secrets aren't left in storage.